`claude-haiku-4-5-20251001` is the pinned snapshot of Claude Haiku 4.5 and serves as the model's ID on the Claude API. A shorter name, `claude-haiku-4-5`, exists for convenience: it is an alias, and the Claude API resolves it to this snapshot. Either string therefore selects the same model there. Other platforms have their own listed IDs; on Amazon Bedrock's `bedrock-runtime` endpoint, for example, the model is `global.anthropic.claude-haiku-4-5-20251001-v1:0`.